**Personalizing the HR Plugin for a company**

Company details can reach Anthropic's HR Plugin in two ways. With nothing configured, the plugin asks the user for the information interactively. The alternative is a settings file. Claude Code users place it at `human-resources/.claude/settings.local.json`, while Cowork users may put it in any folder that they have shared through the folder picker, where it is found automatically. In both products the file is named `settings.local.json`.